**How to tell whether Anthropic has verified a plugin developer's identity**

To learn whether Anthropic has verified the identity of the developer behind a plugin in the Claude marketplace, a reader can check the developer tier on the plugin's listing. On the page for the Theme Examples plugin, for instance, this field appears alongside the plugin's category, Claude settings. Plugins whose developers have had their identity verified by Anthropic are the ones in the tier named Verified.